Some Claude models render the thinking configuration before the tool definitions and system prompt. On those models, altering that configuration costs the tool and system prompt caches in addition to the messages cache. The messages cache is invalidated regardless of rendering order. The trigger in each case is the same Claude API request edit: changing thinking parameters.